The account team comes last in troubleshooting a zero data retention (ZDR) status on a Claude API user profile. A platform asks the team to have Anthropic check the profile when the end customer (the platform's customer who applied for ZDR) is approved but `data_retention_exemption.status` remains something other than `active`. Before this step, the platform has already put its questions to the end customer and reviewed its own requirements, terms, and access type.